Timing numbers for a veterinary clinic's appointment-notes summarizer show a gap: the PHP worker makes a warm-up request to Claude at boot, and that request never appears among the traces, while later ones do. The tracing setup lives in a helper that loads after the warm-up.

Ordering explains it. OpenTelemetry tracing with the Anthropic PHP SDK depends on a tracer provider, the OpenTelemetry object that spans (timed records of operations) come from, and that provider has to be registered before the first call meant to be traced. The fix is to move registration ahead of the warm-up:

```php
use Anthropic\Client;
use OpenTelemetry\API\Trace\Propagation\TraceContextPropagator;
use OpenTelemetry\SDK\Sdk;

// $tracerProvider is an OpenTelemetry TracerProvider built earlier.
Sdk::builder()
    ->setTracerProvider($tracerProvider)
    ->setPropagator(TraceContextPropagator::getInstance())
    ->buildAndRegisterGlobal();

$client = new Client();
// The warm-up request goes here.
```